**Per-message effort: ten models, one common exception**

Per-message effort, which sets a new effort level through a mid-conversation `system` message, is in beta on ten models, with availability differing by platform:

* Claude Fable 5.2, Claude Fable 5.1
* Claude Mythos 5.2, Claude Mythos 5.1
* Claude Opus 5.6, Claude Opus 5.5, Claude Opus 5
* Claude Sonnet 5.6, Claude Sonnet 5.5
* Claude Haiku 5.5

On the Claude API, a model without support, Claude Fable 5 for example, responds with a 400: `output_config.effort requires a model that supports per-turn effort; this model does not`.